The Role field in the practice profile of Anthropic's product-legal plugin (claude-for-legal repository) states what kind of person uses the plugin. It sits under the heading "Who's using this" and takes one of three values: Lawyer / legal professional, Non-lawyer with attorney access, or Non-lawyer without attorney access. A second field, Attorney contact, holds a name, team, outside firm or N/A, and is filled in if the user is a non-lawyer.